**The `values.yaml` comments in each Helm chart**

`values.yaml` exists once per chart in the self-hosted Claude Managed Agents release archive for Kubernetes, and its comments describe the values you can change. `kubernetes/server/chart/values.yaml` covers the server chart, which applies the database schema and runs the servers. `kubernetes/chart/values.yaml` covers the sandbox chart, which runs the dispatcher and the sandbox pods.